System prompt instructions replace assistant prefill on Claude Fable 5.2 and Claude Mythos 5.2. Prefill, in which the request supplies the beginning of the assistant's turn to steer the output, returns a 400 error on these models, so the guidance has to move into the system prompt. Tool choice is restricted too, and only two values are accepted:

```text
{type: "auto"}
{type: "none"}
```

The first, `{type: "auto"}`, is the default.